Browserbase built its public catalog of browser skills, which help agents navigate the web, using Claude Managed Agents with the browse CLI. The CLI authenticates through vaults, the Managed Agents store for credentials. A scheduled deployment periodically validates the catalog to keep it accurate.